**Q: Does the Zoom plugin for Claude include any sample code for showing video in a native Windows app?**

Yes. The Zoom plugin, which lives at `partner-built/zoom-plugin` in Anthropic's knowledge-work-plugins GitHub repository, includes a Windows Video SDK example called `video-rendering.md`. Its full path is `partner-built/zoom-plugin/skills/video-sdk/windows/examples/video-rendering.md`.

The example is titled "Video Rendering with Canvas API" and gives C++ code for subscribing to video and displaying it with the Zoom Video SDK Canvas API, the interface that lets the SDK render video directly to your window. It lays out which callbacks trigger subscribing and unsubscribing, states a critical rule about when to subscribe to remote users, and defines a `VideoCanvasManager` class that manages the video windows.